# Troubleshooting: a dynamic workflow doesn't start in `claude -p` or the Agent SDK

**Symptom.** A Claude Code dynamic workflow, the script that orchestrates many subagents, starts after approval in the interactive CLI. In a `claude -p` run or an Agent SDK application, no approval prompt appears and the workflow doesn't launch.

**Cause.** Claude Code doesn't show the workflow approval prompt in these runs. The Workflow tool call passes through the same permission evaluation as everything else in the session, which means deny rules, ask rules, and `dontAsk` mode all apply to it.

**Fix 1: add an allow rule.** To approve every workflow:

```text
Workflow
```

To approve a single saved workflow by name, here one called `triage-issues`:

```text
Workflow(triage-issues)
```

**Fix 2: approve the call another way.**

* Run in auto mode, where the classifier reviews the call and can approve it.
* Run in bypass permissions mode.
* Return `"allow"` for the call from a `PreToolUse` hook.
* Let your host approve it, either from the MCP tool passed to `--permission-prompt-tool` or from an Agent SDK `canUseTool` callback.

**Still blocked with a hook in place?** Check whether the session is in plan mode. There, a hook's approval isn't enough by itself to start the workflow, and you need a permission rule or your host's approval.

**Related check: the agents' own tools.** Approving the launch is one step. The subagents that the workflow spawns use your permission rules too, so add the tools they need to your allow rules before a long run begins.